**`storage_attach_limit_reached`**

`storage_attach_limit_reached` is an HTTP 400 error code of the Claude API's beta Update Workspace endpoint (`POST /v1/organizations/workspaces/{workspace_id}`). It means the Workspace has reached its limit of 100 different External Storage resources attached over its lifetime. External Storage is a destination that a Workspace can name for retained safeguards data or for transcript copies. Detaching a resource does not free a slot, since detached storage counts toward the limit until it is deleted.